**Q: `ListVaults` works, but listing the credentials in a vault is denied. Both are lists, so what gives?**

On Claude Platform on AWS, `ListVaults` is an AWS IAM action for exactly one route, `GET /v1/vaults`, which enumerates your Claude Managed Agents vaults. Looking inside a particular vault counts as reading that vault, so it needs `GetVault`. That action covers `GET /v1/vaults/{id}`, the credential listing at `GET /v1/vaults/{id}/credentials`, and a single credential at `GET /v1/vaults/{id}/credentials/{id}`. Credential secrets are never readable this way.

`CreateVault` is just as narrow as `ListVaults`: it authorizes only `POST /v1/vaults`. All vault and vault credential calls, reads included, show up in AWS CloudTrail as Management events.